Zoho Show, a presentation plugin in the Claude marketplace, is described as working on existing material as well as on new decks. Its listing names three such abilities: the plugin can restructure existing decks, it can refine individual slides, and it can "turn rough outlines into polished, shareable presentations".